One extra gibibyte separates the two memory sizes recommended for self-hosted Claude Managed Agents servers under heavy dynamic workflow load. Both sizes assume that workflow runs (background executions of agent-written scripts, in beta) frequently come near the default per-server maximum of 128 simultaneous workflow agents. In that situation, one kind of server gets 8 GiB and the other gets 9 GiB, each with 4 vCPUs. What decides between them is whether you use the Files API: if you do, choose 9 GiB.